**Create in AWS and Test setup**

**Create in AWS** is the step of the Claude Console's **Connect storage** dialog where you choose how to build the Amazon S3 resources for customer-owned storage, which keeps Sealed Safety Data in your own bucket under Enterprise Frontier Safeguards (EFS, in beta). The step offers **CloudFormation**, **Terraform**, and **Your own tooling**. After the resources exist, click **Test setup**. Anthropic then checks the bucket, its key, and the roles for Sealed Safety Data, and lists anything that needs fixing.